Shift scheduling for a chain of bakeries involves juggling availability, oven times and delivery slots, and the developer wants Claude to work through the constraints before answering. An old snippet in her notes fixes a number of reasoning tokens, and she is unsure whether it suits current models.

For Fable, Mythos 5/5.1/5.2, Opus 4.6+ and Sonnet 4.6+ on the Claude API, the setting to use is adaptive thinking, written `thinking: {type: "adaptive"}`, with no token figure. Her snippet's form, `thinking: {type: "enabled", budget_tokens: N}`, belongs to older models. Claude Opus 5.6, Claude Sonnet 5.6 and Claude Opus 5.5 reject `budget_tokens` with a 400.

In the TypeScript SDK:

```typescript
const stream = client.messages.stream({
  model: "claude-opus-5-6",
  max_tokens: 64000,
  thinking: { type: "adaptive" },
  messages: [{ role: "user", content: "Draft next week's shift rota" }],
});
```

Opus 5+ and Sonnet 5+ also use adaptive when `thinking` is omitted.